The backend interfaces in Claude for commerce, an open-source blueprint for commerce agents on Claude, are separate for its two agents. The customer-facing shopping agent uses a single interface, which the developer implements over six kinds of service: catalog, cart, preferences, order, policy, and fulfillment. None of its methods places an order, and none moves money. The merchant agent, built for the people running the store, has an interface of its own that reaches analytics, catalog, inventory, pricing, and campaign systems.